Usage limits, spend caps and usage pages in Claude for Government were changed in release 2026.10.07.1 to account for long-prompt pricing. Where a model has a higher price for requests with long prompts, all three count such requests at that higher price. The change applies only to models that have a price of this kind.